A schema paired with a function is what makes up each tool that Claude can be given; `get_repos` for GitHub is one such pair. A developer building the integration alone keeps both halves on the application's server. Moving the schema and the function together onto a separate, dedicated server is what happens under the Model Context Protocol (MCP), where that server is known as an MCP Server.